HTTP 200, a valid verdict body of at most 64 KiB, and delivery inside the configured timeout: an AI security server has to meet all three when Claude Enterprise Inference hooks ask it to allow or deny a request. Each miss counts toward the circuit breaker that halts enforcement, unless the organization is in shadow mode (verdicts are returned but not enforced), which counts no errors. Running late is logged as `DlpWebhookTimeoutError`, another status such as a redirect as `DlpWebhookStatusError`, and a malformed or oversized 200 body as `DlpWebhookResponseError`.